Without a Claude Platform organization that is approved to offer Enterprise Frontier Safeguards (EFS) and has accepted its terms, a company lacks the organization it needs for downloading the eligibility list by API. For EFS offered on Claude Models on Google Cloud (Anthropic managed) or Claude Platform on AWS, a second route exists: request the file from your Anthropic account team, which can send it to you.